`emails[primary].value` is the SCIM attribute that an admin maps when provisioning users from PingOne to Claude, which is available on Enterprise plans and eligible Console organizations only. It is mapped to the PingOne Email Address attribute, the same one used in SAML. Identical attribute sources for SAML and SCIM are critical, and an SSO/SCIM email mismatch is a known troubleshooting issue for Ping Identity.